A backend developer has just cloned anthropics/terraform-provider-anthropic, the repository of the Anthropic Terraform provider. Go and the Terraform CLI are already on her machine. What she wants now is to get from a fresh checkout to a compiled program she can work with, without hunting down each dependency herself.

Two scripts in the repository handle the development setup, run in this order:

```sh
$ scripts/bootstrap
$ scripts/build-provider
```

Together they install all the required dependencies and build the provider binary. The binary is written into the repository's root directory, so that is where she looks for it once the second command finishes.